**Briefing: the Redis Development plugin**

Redis Development is a plugin in the Claude plugin marketplace. Its slug, the short identifier at the end of its marketplace address, is `redis-development`, and the listing is at https://claude.com/marketplace/plugins/redis-development.

According to the listing, the plugin does two things.

The first is to provide best practices for developing with Redis. The listing names five areas for that guidance:

1. Data structures
2. The query engine
3. Vector search
4. Caching
5. Performance optimization

The second is live lookup of the official redis.io documentation. This lookup comes in addition to the best-practice material, so the plugin offers both its own guidance and a way to consult the official Redis documentation.

The listing describes the plugin twice. The headline description reads: "Redis development best practices — data structures, query engine, vector search, caching, and performance optimization, plus live lookup of the official redis.io documentation". A shorter description further down the page repeats the five areas in the same order and stops at "performance optimization", so a reader who sees only that line would miss the documentation lookup.

Between the two descriptions, the page has an "Install in" entry, a "Plugin source" entry with a "View source" link, and an install count, which stood at 2,878 when the listing was recorded.